An engineer at a property-listings site maintains an internal gateway that labels outgoing API calls by URL path. The site's photo-sorting agent runs its commands on company servers, and he wants to know which paths should carry that feature's data handling label.

The feature is self-hosted sandboxes in Claude Managed Agents (beta), and its data handling status applies to three endpoints:

- `/v1/agents`
- `/v1/sessions`
- `/v1/environments`

The label has two parts. For zero data retention (ZDR), the status is not eligible, except for self-hosted Managed Agents under Legacy ZDR; sessions are stateful resources whose transcripts persist until you delete them. For HIPAA, the status is also not eligible, which holds for all Managed Agents sub-features.

He should tag all three paths in the gateway. Tagging only `/v1/environments` would miss the agent and session endpoints that share the same status.